When the assistant writes or updates a versioned document in a claude.ai response, such as a Markdown draft or a piece of code, the Compliance API lists it apart from attached and tool-generated files. Each listed document has an `id`, a `version_id`, a `title` and an `artifact_type` such as `text/markdown`. For Claude Enterprise organizations calling Get chat messages, these entries are in the message's `artifacts` array.